Anthropic support, and not the Verification Portal, handles certain moves from **Internal use** to **Customer use**. The first label means only your team uses Claude, and the second means people outside your business use your product or service. Examples that go through support include an organization whose company accepted the terms for Enterprise Frontier Safeguards (EFS, a Claude Platform beta), an organization with Cyber Verification Program access, and an organization with any form of zero data retention.